Two config entries sit in the settings file of a genealogy site's family-history writer: one for normal calls to Claude and an empty one labeled "live URL," because the developer assumed that text arriving piece by piece needs its own address. No second address exists. The Claude Messages API streams from the same URL, `https://api.anthropic.com/v1/messages`, with the same `Content-Type`, `x-api-key` and `anthropic-version` headers. The switch is in the request body: adding `"stream": true` makes the API answer with Server-Sent Events (SSE), a sequence of small named events, in place of one JSON body. Over raw HTTP with cURL:

```bash
curl https://api.anthropic.com/v1/messages \
  -H "Content-Type: application/json" \
  -H "x-api-key: $ANTHROPIC_API_KEY" \
  -H "anthropic-version: 2026-10-21" \
  -d '{
    "model": "claude-opus-5-6",
    "max_tokens": 64000,
    "stream": true,
    "messages": [{"role": "user", "content": "Write a short life sketch of a 19th-century baker."}]
  }'
```

The code that reads the reply does need changing, because it now receives events and no longer a single JSON object.